**Amazon Bedrock's two limits on multiagent configuration**

Amazon Bedrock restricts Claude Managed Agents (beta) multiagent setups in two ways. First, the `multiagent` field takes just one type there:

```python
multiagent={"type": "coordinator", "agents": [reviewer.id]}
```

That older `coordinator` type delegates only to the agents that it lists and cannot start workflow runs, and the newer `multiagent_20261001` type is not accepted. Second, advisor models, which an agent consults in the middle of a turn, are not available on Bedrock.